**Q: To change a skill that one agent uses in anthropics/financial-services, I edit the copy inside that agent's plugin folder, right?**

No. The files under `plugins/agent-plugins/<slug>/skills/` are bundled copies. The repository's CLAUDE.md says to edit skills in `vertical-plugins/`, where their sources live, and then propagate the changes into the agent bundles:

```
python3 scripts/sync-agent-skills.py
```

The order is edit first, sync second. Changing only the agent's copy, or changing the source and skipping the sync, leaves the two out of step. `scripts/check.py`, which is run before committing, fails whenever an agent's skill copy has drifted from its `vertical-plugins/` source.